**Finding review requests that failed or returned unreviewed**

A model request from a Claude Code self-hosted session can ask for auto mode's server-side review and then fail, or return without it. To find evidence of that when the `auto mode server check` line is missing, go through the log from the runner's most recent start and act on the advice printed in any `[runner:warn]` entry with the text `auto mode's server-side safety check`. A proxy rejection can also fail a turn with no warning at all. Self-hosted environments are a Team and Enterprise public beta, and the test requires v2.1.341 or later on runner and session.